**Checking a Zoom webhook before routing it**

A chatbot that receives Zoom webhooks has to check each request's signature and then decide which code should handle it. The Zoom plugin's Team Chat chatbot example, kept under `partner-built/zoom-plugin` in anthropics/knowledge-work-plugins, does these jobs in a fixed order. Signature verification comes first, before any event is handled. Only afterwards are the event name and its data read, and a `switch (event)` picks the branch.

```javascript
verifyZoomWebhookSignature(req);

const { event, payload } = req.body;
```

Those two statements open the `try` block of the function `handleWebhook`, which lives in `routes/webhook.js`.